**Q: Ahrefs Content Gap gives me a long list of opportunities. How does the Claude plugin decide which come first?**

In the Ahrefs Skills - Automations.app plugin, that job belongs to ahrefs-content-gap. The skill prioritizes Ahrefs Content Gap opportunities by three criteria, as its Claude marketplace listing states them: competitor relevance, SERP evidence and business fit. SERP stands for search engine results page. The ranking therefore weighs how relevant the competitors are, what the search results show, and whether the opportunity suits your business. Like the plugin's other Agent Skills, of which there are twelve in total, it is read-only.